**How Claude Desktop on 3P connects to a host and installs the engine**

After a user picks a host for an SSH remote session, Claude Desktop on third-party (3P), version 1.40609.0 or later, opens the connection using either its built-in SSH client or the OpenSSH client on the device. Settings for that host in the device's `~/.ssh/config` take effect, and any password or one-time code is requested inside the app. Once connected, Claude Desktop puts two components on the host, a remote server and the Claude Code engine, beneath the SSH user's home directory in `~/.claude/remote/`.